A minimal webhook bot is one of four sample shapes in the Team Chat sample comparison of the partner-built Zoom plugin, found in Anthropic's knowledge-work-plugins repository. The comparison rates it best when a developer wants to validate event flow quickly. Its listed strengths are the fastest setup and easy review of signature verification. The watch-out is persistence, because this kind of sample usually holds in-memory state only.